Whether a managed MCP server in Claude Desktop on 3P needs a tenant ID depends on the identity provider behind its "Bring your own client" OAuth sign-in. A single-tenant Entra app must have one, written as `oauth.tenantId` in the `managedMcpServers` entry. With a multi-tenant app or a provider other than Microsoft, the field is blank. GCC High and DoD tenants skip `tenantId` too, and set `oauth.authorizationServer` to `["https://login.microsoftonline.us/<tenant-id>/v2.0"]`.